`ReadWriteSoftDeleteRetentionPrefixes` is the main statement of `anthropic-maintenance`, the maintenance role's policy in the Terraform setup for a customer-held Enterprise Frontier Safeguards (EFS) bucket on Amazon S3. It allows getting, putting and soft-deleting (`s3:DeleteObject`) objects under `slab/`, `media/`, `slab-manifest/` and the matching `safeguards-data/` folders. The role never removes an object version. Other statements add `s3:GetObject` on inventory reports, `s3:ListBucket` confined to the retention and inventory prefixes, and reads of the bucket configuration. One more grants `s3:ListBucketMultipartUploads`, a call Anthropic did not make when the file was written; it is there so that a later use needs no update.